"Six puppy classes means six rounds," reasoned the volunteer who wrote the scheduling helper for a dog-training club. Her Python script pulls the number out of the request and runs `for i in range(6)` around its calls to the Claude API. The count often fails to match what the model actually does.

Predicting the number is unnecessary. In an agentic loop, which runs requested tools and returns their results until the model stops asking, the number of iterations depends on how `claude-opus-5-6` breaks the task down. It might take one pass or several. The code follows the response instead of a counter:

```python
while response.stop_reason == "tool_use":
    ...  # run tools, append results, reassign response
```

While `stop_reason` is `"tool_use"`, a tool result is awaited and another pass runs. The number parsing and the `range` call can be deleted, since the script no longer needs the count in advance.